**Q: Is finding `tool_use` blocks enough to start executing, or does the stop reason matter too? First time writing a streaming agent loop for Claude in Python.**

Both matter. Gather the blocks from the final message, but execute them only if `response.stop_reason` equals `"tool_use"`. In a manual loop on the Claude API, you first deal with the reasons that have specific handling (`pause_turn`, `schema_enforcement_failed`, `end_turn`, `refusal`, `max_tokens`). Whatever is left and isn't `"tool_use"` counts as an early stop and should raise:

```python
tool_uses = [b for b in response.content if b.type == "tool_use"]
# ... specific stop reasons handled above ...
if response.stop_reason != "tool_use":
    raise RuntimeError(f"stopped early: {response.stop_reason}")

for block in tool_uses:
    ...  # validate block.input, then run
```

Here `response` comes from `stream.get_final_message()` in the Anthropic Python SDK.